**Q: Several users show `nothing_to_copy` in Claude Desktop's migration status file. How can I see why?**

Read the `reason` field. In `history-import-status.json`, written by Claude Desktop 4.16336.0 and later during the move to Claude Enterprise, it accompanies the states `nothing_to_copy` and `unknown`. Here, Claude (third-party) means Claude Desktop on your cloud provider.

- `no_third_party_profile`: this user account has no Claude (third-party) chats or sessions folder.
- `third_party_profile_removed`: that folder was removed after the migration began.
- `third_party_profile_not_recognized`: Claude can't confirm the folder belongs to Claude (third-party).
- `no_third_party_sessions`: the folder holds no chats or sessions that Claude offers to migrate.
- `import_record_unreadable`: the reason given for the `unknown` state.

Entries with `no_third_party_profile` or `no_third_party_sessions` change if the user later creates chats or sessions with your cloud provider.